**Q: What's the minimum I need to tell Claude Cowork for audit prep?**

The audit scope or control framework. Claude Cowork, in the Claude desktop app, needs that information so it can categorize your documents against it. For a SOC 2 audit, you might name SOC 2 as the framework and say that the scope covers security, availability, and confidentiality. You also give Claude access to the folder that holds the documents. From there Claude categorizes everything, renames the files to match their categories, and flags gaps in your documentation. It does that work while you move on to something else, though it may ask you a few questions about scope and requirements after the first prompt.